Appending a script to `$PROFILE` is how completion for Claude API commands persists across PowerShell sessions, while sending that script to `Invoke-Expression` loads it directly. In both cases the script is produced by Anthropic's `ant` CLI, called with a quoted `'@completion'` and the shell argument `pwsh`:

```powershell
# Load completion
ant '@completion' pwsh | Out-String | Invoke-Expression
# Persist across sessions
ant '@completion' pwsh >> $PROFILE
```